A university's screening service fails whenever a staff member attaches a document, because the handler looks for conversation text that isn't there. The developer also planned to approve uploads tied to a conversation identifier she had seen earlier.

She is receiving file frames from Inference hooks, a feature for Claude Enterprise organizations only. File checks are in beta and require **Check files** to be on. A file frame, with `type` set to `"file"`, asks the AI security server to allow or deny one upload. It has a `file` object and no `messages` or `model`, so the handler should branch on `type` before reading those fields.

Her approval plan should be dropped. In a file frame, `session_id` is the conversation identifier that the app sent, or `null` where there is no session. It doesn't prove that the conversation exists or belongs to that member, so no rule should rest on it.